**Reviewing every new vendor automatically**

A team can have a scored memo and mitigation list written into each new risk-review folder without starting the review by hand. Claude needs access to the entire Vendors folder so it can see each vendor that is added, plus a saved custom skill such as `/vendor-risk`. Because the folder is local, the computer must be on and awake and the Claude desktop app must be open when the run happens, for example at 9am on weekdays. In Claude Cowork this is a scheduled task, set up by asking Claude or through Scheduled in the sidebar.